# Worked example: checking a Google Cloud deployment of Claude Desktop on 3P against the HIPAA rules

An administrator has set up Claude Desktop on third-party (3P), the mode that routes inference through a configured provider, and wants to offer Claude Opus 5.6 through Google Cloud. Four checks show how the rules for protected health information (PHI) apply.

**Check 1: which Google Cloud provider is configured?** Two have similar names. If the provider is Claude Models on Google Cloud (Anthropic managed), conversations go to Anthropic, and Anthropic's business associate agreement (BAA) doesn't cover Claude Desktop there, even with HIPAA readiness enabled. PHI must stay out of those sessions, and the same rule applies to Claude Platform on AWS. In this example the provider is Google Cloud's Agent Platform, so the administrator continues.

**Check 2: does the model require data sharing?** Some models on Google Cloud's Agent Platform do, and Claude Opus 5.6 is one of them. The requirement is lifted only when the Google Cloud project is approved to use the model with zero data retention.

**Check 3: what follows from the project's status?** If the project lacks that approval, using Claude Opus 5.6 means turning on data sharing for it. Anthropic then has access to users' prompts to that model and to its responses. This is the exception to the usual rule on this provider, under which Anthropic receives no prompts or completions and doesn't interact with uploaded PHI. If the project has the approval, data sharing isn't required for the model.

**Check 4: is the rest in place?** A HIPAA-compliant solution on Google Cloud's Agent Platform needs a BAA with the cloud service provider, and any MCP servers should be reviewed for HIPAA compliance before they are connected.